**Q: I'm new to running agents unattended. What does the scheduled repository reviewer actually write to its log after each review, so I know what to grep for?**

In that Claude Cookbook recipe, built on the Python Claude Agent SDK, a function called `report()` prints three kinds of lines.

First comes one summary line with `session=`, `subtype=`, `turns=`, `denials=`, `cost_usd=` and `tools_attempted=`. The cost has four decimals, or reads `n/a` when `total_cost_usd` is `None`. The tool list is de-duplicated. Next comes a `VERDICT:` line. After that, each finding gets its own line, but only when its `id`, `file` and `summary` are all strings:

```python
match finding:
    case {"id": str(finding_id), "file": str(file_path), "summary": str(summary)}:
        print(f" {clip(finding_id)} {clip(file_path)}: {clip(summary)}")
```

Here `clip` is the recipe's length cap. A finding in any other shape is not printed.